**`permissions.blockWritesOutsideWorkingDirectories` in Claude Code**

`permissions.blockWritesOutsideWorkingDirectories` is a setting that arrived in version 2.1.314 of Claude Code, Anthropic's agentic coding tool. It applies to three tools: Write, Edit and NotebookEdit. Under this setting, each of them refuses a path that lies outside the working directories. The refusal holds in every permission mode, so the mode a session runs in does not change the outcome.

```
permissions.blockWritesOutsideWorkingDirectories
```